**Three usage fields, two sides of the breakpoint**

`cache_read_input_tokens`, `cache_creation_input_tokens` and `input_tokens` divide a Claude API request according to where tokens sit relative to the cache breakpoint, the point up to which prompt caching stores content.

- `cache_read_input_tokens`: before the breakpoint and already cached (reads)
- `cache_creation_input_tokens`: before the breakpoint and being cached now (writes)
- `input_tokens`: after the last breakpoint, and not eligible for cache

The first two describe the same side of the prompt and differ in whether the content was cached earlier.